Assistant prefill, where a request supplies the opening of the assistant's reply, has to be replaced when Messages API code moves from Claude Opus 4.5 or earlier to Claude Fable 5.2. Put the guidance into system prompt instructions instead. The same migration step covers tool calls: parse tool input with a standard JSON parser.